A data engineer named Tomás has a mixed queue on Monday. A marketer sent a request in plain English, a report needs several tables joined and summed, one query crawls over a huge events table, and a colleague forgot the Snowflake way to write something. He wonders whether one tool fits all four. The description of the `write-query` skill, part of the Data Analyst plugin in Anthropic's knowledge-work-plugins repository, lists these uses: translating a natural-language data need into SQL, building a multi-CTE query with joins and aggregations, optimizing a query against a large partitioned table, and getting dialect-specific syntax for Snowflake, BigQuery, Postgres and others. A CTE is a named step written in a WITH clause. Tomás can start each job with `/write-query` followed by a description of the data he needs.